A cap of 64k tokens, up from 21k, and a local timeout of 300s, up from 120s, were the new limits Claude Code 2.1.83 set for its non-streaming fallback. The stated aim was to make truncation of fallback requests less likely. For users who want no non-streaming fallback at all after a streaming failure, the same version of Anthropic's coding tool introduced the env var `CLAUDE_CODE_DISABLE_NONSTREAMING_FALLBACK`.